**Our designer wants to remove the email address from the "add Claude as a login" confirmation form, and a partner wants to embed the form in an iframe. Any objections?**

Object to both. Someone can trick a user's browser into logging in to the wrong account, for example with an emailed sign-in link. If your app then links Sign in with Claude (currently in beta) to that account, the user's later sign-ins go to the wrong account.

The address on the form is how the user sees which account is about to be linked, so keep it, and make sure that it's the account's verified email address. As for the embed, don't allow other sites to show this form in a frame.